**Q: Where in the Claude Tag settings do I restrict which Linear projects Claude can write to? I can't find the toggle.**

There isn't one on the Claude Tag side. Linear itself is the only place where you can limit which projects Claude writes to. Do it when you create the Linear personal API key for the Claude Tag connector: scope the key to specific Linear teams at creation time, from the dedicated Linear seat you set up for Claude. Claude Tag does govern a different kind of reach, namely the workspaces and channels where the connector is on, but that doesn't narrow what the key can write to inside Linear.